Last year a fitness community trained a classifier on thousands of hand-labeled posts. Now the product team wants to start flagging a new kind of risky diet advice, and the data team estimates weeks of relabeling before the classifier can learn the rule. More rule changes are already planned.

When moderation policies are likely to change or evolve over time, Claude is a better fit than traditional machine learning. Changing an established traditional ML approach is a laborious and data-intensive undertaking. Claude can adapt to changes or additions to moderation policies without extensive relabeling of training data as product or customer needs shift.

In a content moderation setup with Claude, the application defines its needs in a prompt and keeps a list of unsafe categories, the kinds of content to flag. That list can be customized, so the fitness community adds a category for the new rule.